`POST /v1/oauth/token` is the Claude API endpoint where an Azure workload trades its Microsoft Entra token for a short-lived Anthropic access token under Workload Identity Federation (WIF). When the exchange succeeds, the endpoint answers with HTTP status `200`. The response body includes an `access_token` whose value begins with `sk-ant-oat01-`, along with an `expires_in` value expressed in seconds. The workload then calls Claude with that access token.